**Which models report a full context window**

Whether the Claude Messages API can signal a full context window through `stop_reason` depends on the model generation. Claude 4.5 and later models can return `model_context_window_exceeded` with no beta header in the request. Models released before Claude 4.5 need an opt-in for the same value. To turn it on for those earlier models, add the beta header `model-context-window-exceeded-2025-08-26` to the request.